No two users ever share the sandbox in which Claude runs code, and execution halts if a prompt injection classifier spots malicious manipulation of the prompt. Anthropic also caps how long tasks run and how long one container stays in use, which guards against loops of malicious activity, and it deliberately restricts network, container and storage resources. Red-teaming and security testing continue as an ongoing process. Organizations are still encouraged to weigh all of this against their specific security requirements before turning on the feature it protects, Claude's code execution and file creation.